**`perf_fields` entries and `prices` entries**

`perf_fields` labels performance measurements in `_state.json`, the state and report configuration of a `/claude-api hillclimb` loop on a Claude-powered app. Each entry in the example gives an `id`, a `label` and a `unit`. `prices` supplies per-model rates, with `in` for input and `out` for output. Both keys are optional.

```json
{ "perf_fields": [
    {"id": "cost_usd",  "label": "Cost",    "unit": "$"},
    {"id": "latency_s", "label": "Latency", "unit": "s"}
  ],
  "prices": { "my-custom-model": {"in": 2.0, "out": 8.0} } }
```